**The `mcpdo` connection daemon**

The `mcpdo` daemon is the process that holds `mcpdo`'s persistent connections to MCP servers. It starts automatically and exits about a minute after the last connection closes. If a daemon from the previous release is still running after you upgrade the MCP Inspector, it is refused with `daemon_version_mismatch`. Stop it, and the next command starts a fresh one:

```bash
mcpdo daemon stop
```